**Q: Our team built custom deal properties in HubSpot and we're fussy about pipelines. If I run a cleanup with the `crm-autopilot` skill, what's off limits?**

The `crm-autopilot` skill, part of Anthropic's Small Business plugin, has a never-write list for HubSpot deals during cleanup. It covers `dealstage`, `pipeline`, `hubspot_owner_id` and any custom property. The reason given in the skill's reference file, `hubspot-fields.md`, is that those fields are owner-managed. Under that instruction, a cleanup does not move a deal to another stage or pipeline, reassign its owner, or write to the custom properties your team created.